**Choosing when Claude reviews a repository's pull requests**

One review at the moment a GitHub pull request opens or is marked ready for review corresponds to the option "Once after PR creation." The alternatives are "After every push" and "Manual," and the choice is made repository by repository. The same table that lists the repositories reports an average cost per review for each, drawn from recent activity. These are the review triggers of Code Review for Claude Code, a Team and Enterprise feature unavailable under zero data retention.